Picsart Media Studio is a Claude plugin that can work with the user's own media. A photo can be uploaded or picked from the user's Picsart Drive. The marketplace listing illustrates this under "Use Your Own Media" with the example prompt "Upload a photo or pick one from my Picsart Drive and put it in a heart-shaped frame."